# Review comments on an admin script that stopped sending the Skills beta header

A pull request removes `anthropic-beta: skills-2025-10-02` from a Python admin script that calls the Skills API, the Claude API endpoints for managing Agent Skills (folders of instructions, scripts and resources for Claude). The script works on parsed JSON responses, and these lines were left untouched:

```python
is_ours = skill["source"] == "custom"   # 1
more = page["has_more"]                 # 2
oldest = page["data"][0]                # 3
```

**Line 1.** This comparison assumes the beta, where `source` was the string `"custom"` or `"anthropic"`. The field is now an object like `{"type": "custom"}` (`"anthropic_example"` is the example catalog value), so the test never matches. Write `skill["source"]["type"] == "custom"`.

**Line 2.** Current list responses contain `data` and `next_page` only, and `has_more` belongs to the beta shape. Discard any cursors saved before the change, because a cursor issued under one shape is invalid under the other. `limit` takes 1 to 1,000 and defaults to 20.

**Line 3.** Versions were listed oldest first in the beta and are now listed newest first, so this variable holds the newest version when `page` is the first page. To look up the newest version, `GET /v1/skills/{skill_id}/versions/latest` needs one call. URLs built from stored epoch-microsecond strings should move to `skver_...` version IDs. Stored IDs beginning with `skill_version_` from the beta are still accepted as input.

**Blocking issue.** The script also sends `DELETE /v1/skills/{skill_id}` and counts on a 400 error to protect Skills that still have versions. Only the beta refused that way. Without the header, the call removes the Skill together with every version, so the script needs its own check before merging.